**Q: If Emergent's enterprise coding agent scored so well, why did the company move to consumers?**

Slow feedback was the problem. Emergent's second product, which followed its QA testing tool, was an enterprise coding agent that topped SWE (software engineering) benchmarks, according to Anthropic's case study on the company. Enterprise sales cycles, however, stretched feedback out to months. In January, Emergent pivoted again, this time toward consumers. It packaged the agent into a web platform where anyone could start building immediately. The case study describes that final pivot to consumers as powered by Claude's capabilities.